**`slack_workspace_id` in `anthropic_beta_claude_tag_bundle_target`**

`slack_workspace_id` is an optional argument, of type String, on the Anthropic Terraform provider's `anthropic_beta_claude_tag_bundle_target` resource, which attaches one Bundle to one Slack channel or one Slack workspace. The argument gives the identifier of the Slack workspace to attach the Bundle to, and that identifier starts with `slws_`. It cannot be updated in place. A changed value causes Terraform to replace the resource by destroying it and creating it again.